Three limits tell you when a CSV of claude.ai organization events is not enough: how far back it can look is capped, it comes in no form other than a downloaded CSV, and it leaves out the content of chats, files, and projects. A team that wants to feed events into its tooling continuously should build on Anthropic's Compliance API. The significantly narrower feature with those three limits is the audit log export.